**Q: If we pointed a workload at Claude Fable 5.2 instead of Claude Mythos 5, which listed specs would actually move?**

Two of them: price and knowledge cutoff. Claude Fable 5.2 costs $8 per million input tokens and $40 per million output tokens, while Claude Mythos 5 costs $10 and $50. Fable 5.2 also has the later reliable knowledge cutoff, June 2026 against January 2026.

Four headline specs stay where they are. Both models have a 1M-token context window, a 128K max output on the synchronous Messages API, adaptive thinking that is always on, and a default effort of `high` on the Claude API. Claude Mythos 5 is available only to organizations verified through Anthropic's verification programs.